# Briefing for cloud administrators: before developers adopt Claude Platform on AWS

To: AWS account administrators
Subject: account-level items for teams leaving Amazon Bedrock

Developers will change their own code. The items below fall to whoever manages accounts, IAM and logging. Claude Platform on AWS is Anthropic's platform reached through an AWS account, with Anthropic operating the stack.

**An Anthropic organization appears.** Bedrock never required one. Signing up for Claude Platform on AWS provisions a new organization. If the company already has an Anthropic organization, it can't be converted, so plan for the new one as a separate entity.

**IAM policies need a different namespace.** Statements written for `bedrock` or `bedrock-mantle` actions describe the Bedrock integrations. The new platform's actions live under `aws-external-anthropic`, and two STS actions are needed as well. The same string, `aws-external-anthropic`, is the service name in SigV4 signatures.

**API key users need new credentials.** A team that authenticates with an Amazon Bedrock API key replaces it with a Claude Platform on AWS API key. The key alone is not sufficient, because the IAM permissions to use it must also be granted.

**Region planning uses another rule.** On Bedrock, availability follows the Amazon Bedrock regions list. Claude Platform on AWS is offered in all AWS commercial regions.

**Logging stays under your control.** AWS CloudTrail is set up in your own AWS account, and enabling it does not open your content to AWS or Anthropic beyond what is necessary for billing and operating the service. Its coverage has one boundary: it can capture all requests that travel through the AWS gateway, but not Claude Console requests that reach Anthropic directly from pages that bypass the gateway.